**Q: My Python helper for Claude on Amazon Bedrock returns the text and the content parts, but not `stopReason`. Do I have to rewrite it before I can spot tool calls?**

You can manage without it for now. `stopReason` is the top-level response field that equals `"tool_use"` when Claude wants to call a tool, but the content parts reveal the same thing. Go through the parts list, which comes from `response["output"]["message"]["content"]`, and check whether any entry has a `toolUse` key:

```python
text, parts = chat(messages, tools=tools)
wants_tool = any("toolUse" in part for part in parts)
```

When an entry with that key exists, Claude is asking for a tool, and that entry holds the `toolUseId`, `name` and `input` you need. You can extend the helper later to return `stopReason` directly.